Timing matters when a developer strips nonstandard keywords from a strict tool's schema for Claude Opus 5.6. In a new conversation, there are no earlier turns to conflict with. In a running one, the altered schema is an edit to `tools`, and a request that sends back an earlier thinking block can fail with a 400 error by default. New conversations are the preferred place for the change, because Claude Opus 5.6 conversations need to be append-only.